**Q: Am I right that Apple hands my app the token it uses for the Claude API under App Attest?**

Not quite: Apple's service does the attesting, and Anthropic issues the token. On an iOS or macOS device's first use of Claude, three things happen in order:

1. The app asks Anthropic for a challenge.
2. It attests the device using Apple's `DCAppAttestService`.
3. It exchanges the verified attestation for a short-lived access token.

The attestation is the proof that this installation is a genuine, unmodified build of the app you registered in the Claude Console. All three steps are run for you by the Claude for Foundation Models Swift package, which is in beta and needs the OS 27 betas.